Claude Opus 5.6 and Claude Sonnet 5.6 deliver the streamed thinking summary after their reasoning has ended. A Messages API request that sets `display: "summarized"` in the `thinking` parameter should therefore expect a pause on these two models before summary text shows up. If `thinking_delta` events, the events that carry thinking text, are sent during the pause, they are empty.